# `matter.md` and `history.md` compared

When the `/matter-intake` skill of the litigation-legal plugin (anthropics/claude-for-legal) takes in a new matter, it writes two Markdown files into one folder, `~/.claude/plugins/config/claude-for-legal/litigation-legal/matters/[slug]/`. The slug is the matter's short name: lowercase, hyphenated, with the year at the end, as in the skill's examples `acme-v-us-2026` and `ftc-inquiry-2026`. Claude is told to confirm that the slug is unique in `_log.yaml`, the portfolio log, before writing anything.

| | `matter.md` | `history.md` |
|---|---|---|
| Purpose | Full narrative of the intake | Append-only event log |
| Opening | Work-product header that differs by role | Title `# History: [Matter Name]` |
| Organization | Sections by topic | Dated entries, most recent at top |
| Content at intake | Every section of the template | Entry zero, "Matter opened" |

The `matter.md` template has sections for identification, conflicts, risk triage, materiality, outside counsel, internal owners, legal hold, key dates, initial theory and open questions. It ends with a table of seed documents, pairing each document with its path or the words "not yet shared". Its initial theory section carries an `SME VERIFY` tag, which warns that the theory at intake is a working hypothesis and should be confirmed with outside counsel before any filing or material communication that assumes that framing.

The history file starts with a single entry. The skill seeds it with the intake itself, dated and headed "Matter opened". That entry states how the matter came in, who brought it in, a summary of the initial triage, the outside counsel assigned, and whether a legal hold was issued.